# Runbook: cutting off a retired vendor's hosts in Claude Tag

**Use when** a Claude Tag Bundle has an allow entry for hosts that Claude should no longer reach. The steps use the Python SDK with the Claude Tag API (beta; Claude Enterprise organizations only) and an Enterprise Admin API key.

**Step 1: Confirm that the entry is writable.** Fetch it and inspect `read_only`. A value of `true` means the entry carries a setting beyond this API's reach, for instance a condition in `match.condition`, a priority of its own that shifts it in the order of precedence, or an approval requirement. Stop here in that case, because updating or deleting the entry returns `400` with `domain_read_only`.

**Step 2: Flip the action.**

```python
client = anthropic.Anthropic()

domain = client.beta.organization.claude_tag.bundles.domains.update(
    "apr_01Tk7mWb4XcQ9dF2yLs8Vn3e",
    bundle_id="capp_011CZkZjLP1cWxj5EtMmdgbq",
    match={"ports": None, "methods": None, "path_patterns": None},
    action={"type": "block"},
)

print(domain.action.type)
```

The first argument is the entry's ID and `bundle_id` names its Bundle. With the three match fields set to `None`, the entry blocks every request to its hosts. Don't shorten the call to `action` alone. Moving an entry from allow to block, or back, requires `ports`, `methods`, and `path_patterns` in that same request, and leaving them out yields a `400` with no error code.

**Step 3: Verify.** `domain.action.type` on the returned entry should be `block`.

**Step 4: Look for other routes.** In an environment that Anthropic hosts, Bundles attached to a Slack channel are checked before those attached to its workspace, so a channel's allow entry can override a workspace block. Domain entries also don't govern Claude's fetch tool or plain HTTP requests. The environment's network access setting controls those.